**`pkg_check_modules` in the Zoom GTK app's CMakeLists.txt**

The CMakeLists.txt for the Linux GTK Zoom Video SDK app, shown in the Zoom plugin's "SDK Wrappers and GUI Integration" guide (Anthropic's knowledge-work-plugins repository), locates its libraries through pkg-config. It first loads pkg-config support with `find_package(PkgConfig REQUIRED)`, then makes three `pkg_check_modules` calls. These look up `gtkmm-3.0` under the name `GTKMM`, `sdl2` under `SDL2` and `alsa` under `ALSA`, and each is marked `REQUIRED`.

```cmake
# CMakeLists.txt
find_package(PkgConfig REQUIRED)
pkg_check_modules(GTKMM REQUIRED gtkmm-3.0)
pkg_check_modules(SDL2 REQUIRED sdl2)
pkg_check_modules(ALSA REQUIRED alsa)
```